**Stopping repeated prompts when entering an outside worktree**

If you keep git worktrees somewhere other than `.claude/worktrees/`, Claude Code's terminal has a prompt for entering them. Answering it repeatedly is avoidable since the January 6, 2027 release, version 2.1.361. That version gave the prompt a new choice, "don't ask again", for anyone who wants the question to stop coming back.